A developer building a language-tutoring chat app wants the tutor's reply to appear word by word, while long lessons still send only the newest messages. On Claude Platform, message threads (beta, header `message-threads-2026-08-12`) keep the conversation on the server for a short time, and the SDK thread helper can stream each turn. The streaming method depends on the SDK language:

- Python, TypeScript and Ruby: `thread.stream(...)`
- C#: `thread.SendStreaming(...)`
- Go: `thread.SendStreaming(ctx, params)`
- Java: `thread.sendStreaming(...)`
- PHP: `$thread->sendStream(...)`

C# has one timing detail. Calling `thread.SendStreaming(...)` doesn't send anything yet, because the request goes out when you start to read the stream. A C# tutor backend that makes the call and reads it later will see the request begin at that later moment.